**Finding the worktree a subagent left behind**

A subagent launched by Claude Code's `Agent` tool can work in an isolated worktree, which the `isolation` input requests with `"worktree"`. When Claude Code keeps that worktree, a Python Agent SDK application can locate it from the tool result whose `status` is `"completed"`. The location arrives as `worktreePath`. The branch name arrives as `worktreeBranch`, but only if git was what Claude Code used to create the worktree.

```python
{
    "status": "completed",
    # ...
    "worktreePath": str | None,    # present when the worktree was kept
    "worktreeBranch": str | None,  # present when it was created with git
}
```